**I've used Claude Tag for written drafts, but now I need a status page that teammates can open in a browser. Can it do that, and who would be able to see it?**

It can. When the deliverable is a page people open, such as a dashboard or a status page, ask for one directly in Slack:

```text
@Claude build a status page from the open items in this channel and post the link here.
```

Claude Tag publishes it as a web page hosted on claude.ai and posts the link in the thread. To change the page later, ask in that same thread and Claude updates it.

As for visibility, anyone with access to the Slack channel can open the page.